**Are `path` and `content` both required on a memory update?**

*Python SDK, Claude Managed Agents. The signature shows both. I only want to fix a typo.*

Send just `content`. `client.beta.memory_stores.memories.update` accepts three combinations: new `content` alone to edit the text, a new `path` alone to rename the memory, or both together in one call.

```python
# text only
client.beta.memory_stores.memories.update(
    mem.id, memory_store_id=store.id, content="Invoices go out on Fridays."
)

# text and path together
client.beta.memory_stores.memories.update(
    mem.id,
    memory_store_id=store.id,
    path="/billing/schedule.md",
    content="Invoices go out on Fridays.",
)
```

In every case the memory is identified by its `mem_...` ID. When a rename is involved, an occupied destination returns `409 memory_path_conflict_error`. The memory store API is in public beta under `agent-memory-2026-07-22`, a header the SDK sets automatically.